**How do I make a Claude cost report reproducible? And once a month has closed, can I book the API's number as what we owe?**

For stable results from the beta Usage and Cost Analytics API, anchor the end of your range to `data_refreshed_at`, the response field that marks where complete data ends. Take a value you've already seen in an earlier response and set `ending_at` to that moment or before it. The range then contains only data that was complete.

Don't book the number, though. Figures from `/v1/organizations/analytics/cost` can still be revised after a month has closed. The invoice is the record of billed amounts, so use it for accounting and keep the API for analysis of where the spend went.